The Zoom plugin's rate-limits reference, part of Anthropic's knowledge-work-plugins repository, has a numbered list of five best practices for staying inside Zoom API rate limits. In order, they are: cache GET responses, use webhooks instead of polling, batch operations, use QSS for quality data, and distribute requests over time. QSS is Zoom's push-based feed for Quality of Service data, which streams telemetry via webhooks/WebSocket.